**From talking about a task to getting it done**

An engineering team settles on a fix in a thread, and Claude opens the pull request. A data question comes up, and Claude runs the warehouse query that answers it. Ahead of a sales call, Claude pulls the account from the CRM, and on a support ticket it drafts the reply. Each of these depends on the right tool being linked to the channel. In Claude Tag, those linked team tools are known as connections.